**Prompt caching**

Prompt caching is a Claude API feature that caches prompt context and reuses it. It has two benefits: cost savings and faster responses. Detailed instructions appear in the Claude Cookbook recipe "Prompt caching through the Claude API", which Alex Albert wrote. That recipe is dated August 2024 and belongs to the Cookbook's Responses category.